`client.Models.List()` in the Anthropic C# SDK lists Claude API models and returns a `Task<ModelListPage>`. That task is not directly async-enumerable, so putting the call straight into an `await foreach` loop is a compile error. Await the task first to obtain the page, then walk its `Items` with an ordinary `foreach`:

```csharp
var page = await client.Models.List();
foreach (var m in page.Items)
{
    Console.WriteLine(m);
}
```